Looking through transcripts from a translation agency's terminology agent, an engineer notices a pattern. Each helper opens long product manuals, finds the technical terms, copies them out with context and stops. All of this runs on `claude-opus-5-6`, the same model that later resolves conflicting terms.

Delegated research of this kind is a poor use of a large model. It consists mostly of searching, reading and extracting, which means many input tokens and little hard reasoning.

Claude Managed Agents (beta) lets the engineer divide the labor by model within one multiagent session. He creates a second agent on a smaller current-generation model such as Claude Haiku 5.5 and lists it in the roster, the set of agents the coordinator can delegate to. The small worker does the bulk reading of manuals, billed at its own model's rates. The coordinator on `claude-opus-5-6` spends its tokens on planning the job, checking the extracted terms and synthesizing the glossary.